The ad-manager skill in Anthropic's Small Business plugin covers the case where a business owner, shown a set of ad changes, replies "just do all of it." Claude is told to restate the total dollar impact in one line and get a yes on that number specifically. The skill's example, with sample figures, reads: "that's USD 860 saved and USD 460 added, net saving USD 400 a month, four changes. Confirm?"